**Giving SessionEnd hooks more time in Claude Code**

SessionEnd hooks in Claude Code run within a time budget in three situations: session exit, `/clear`, and switching sessions through interactive `/resume`. To replace that budget with a figure of your own, give a number of milliseconds in the environment variable `CLAUDE_CODE_SESSIONEND_HOOKS_TIMEOUT_MS`. Choose the figure knowing that it also becomes the per-hook timeout for each hook lacking its own `timeout` setting.

```powershell
$env:CLAUDE_CODE_SESSIONEND_HOOKS_TIMEOUT_MS = "5000"
claude
```